# The Five-Step Pattern of the Zoom Video SDK for Web

Anthropic's knowledge-work-plugins repository includes a partner-built Zoom plugin, and that plugin's video-sdk skill teaches that every feature of the Zoom Video SDK for Web follows one universal pattern. The pattern has five steps, which run in a fixed order:

```
1. Create Client    →  client = ZoomVideo.createClient()
2. Initialize SDK   →  await client.init(language, dependentAssets, options)
3. Join Session     →  await client.join(topic, signature, userName, password)
4. Get Stream       →  stream = client.getMediaStream()  ← ONLY AFTER JOIN!
5. Use Features     →  await stream.startVideo() + client.on('event', handler)
```

The first step produces the client, the object that serves as the entry point for the entire SDK. `ZoomVideo` is the default import from `@zoom/videosdk`, and `VideoQuality` is a named import from the same package. The client is a singleton, meaning that only one instance exists: repeated calls to `ZoomVideo.createClient()` hand back that same instance.

Initialization comes second. `client.init()` takes a `language` code such as 'en-US' or 'zh-CN', a `dependentAssets` value that names the asset source, and an optional `options` object. Setting `webrtc: true` among the options enables WebRTC mode for HD.

```javascript
import ZoomVideo, { VideoQuality } from '@zoom/videosdk';

const client = ZoomVideo.createClient();
await client.init('en-US', 'Global', { patchJsMedia: true });
```

Steps three and four carry the pattern's main warning. The media stream, which starts and renders video and audio, may be fetched only once `client.join()` has completed. The skill names the reverse order as the #1 mistake, because `client.getMediaStream()` called before the join leaves the stream undefined. Correct code awaits `client.join(...)` first and then runs `const stream = client.getMediaStream()`. The fifth step then uses the stream's features and registers event handlers on the client.